**The cloud metadata endpoint and Claude Code self-hosted sessions**

The cloud metadata endpoint must be blocked from sessions to keep them off the runner host's identity in a Claude Code self-hosted environment (public beta on Team and Enterprise plans). Subnet-level egress policies don't intercept link-local metadata traffic, so the block belongs in the container itself. The measures are:

* IMDSv2 with a hop limit of one
* GKE Workload Identity with metadata concealment
* An explicit deny for `169.254.169.254` in the session container's network namespace